# Worked example: structured output from Claude with Valibot in TypeScript

A team that validates its data with Valibot wants Claude to return a list of primes as a parsed object. Valibot is one of the libraries covered by Standard Schema support in the Anthropic TypeScript SDK. That support currently lives in the beta namespace, which means the helper comes from `@anthropic-ai/sdk/helpers/beta/standard-schema` and the method is `client.beta.messages.parse()`.

```ts
import { betaStandardSchemaOutputFormat } from '@anthropic-ai/sdk/helpers/beta/standard-schema';
import Anthropic from '@anthropic-ai/sdk';
import * as v from 'valibot';
import { toStandardJsonSchema } from '@valibot/to-json-schema';

const client = new Anthropic();

const NumbersResponse = toStandardJsonSchema(
  v.object({
    primes: v.array(v.number()),
  }),
);

const message = await client.beta.messages.parse({
  model: 'claude-sonnet-5-6',
  max_tokens: 1024,
  messages: [{ role: 'user', content: 'What are the first 3 prime numbers?' }],
  output_config: {
    format: betaStandardSchemaOutputFormat(NumbersResponse),
  },
});

console.log(message.parsed_output?.primes); // [2, 3, 5]
```

The Valibot object is first wrapped with `toStandardJsonSchema` from `@valibot/to-json-schema`. The SDK helper then uses two parts of the schema. On the way out, it derives the JSON schema sent to the API from the `~standard.jsonSchema` interface, known as Standard JSON Schema. On the way back, it validates and parses the response with the schema's synchronous `~standard.validate`.

Some libraries, or some versions of them, don't implement `~standard.jsonSchema`. In that case, supply the JSON schema yourself through the helper's `jsonSchema?: Record<string, unknown>` option, and it is sent in place of a derived one.

Zod users have a dedicated helper for the same job: `zodOutputFormat(zodObject)` creates the JSON schema output format from a Zod schema, and validation and parsing of the response are done by Zod.